**Postmortem: a `TypeError` fix that became a 400 (`anthropic` Python SDK 1.x, Claude Opus 4.7)**

*What happened.* A ticket-tagging job that calls Claude Opus 4.7 was being moved from the `anthropic` Python SDK 0.x to 1.x. In the same change, a developer added an explicit `temperature=` argument set to the parameter's default value. The first run stopped with a `TypeError`. In 1.x the sampling arguments `temperature`, `top_p` and `top_k` are absent from the signatures of `messages.create()`, `messages.stream()`, `messages.parse()`, the matching `beta.messages` methods and `beta.messages.tool_runner()`.

*The wrong fix.* The developer moved the value into `extra_body`, a dict that the SDK merges into the request JSON unchanged. Python stopped complaining, the request reached the Claude API, and the API answered 400.

*Root cause.* The team assumed that a default value is harmless. Claude Opus 4.7 and later refuse every request that carries one of the three parameters, default or not. The tolerance they had in mind belongs to other models: Claude Sonnet 5.6, Sonnet 5.5, Sonnet 5 and Haiku 5.5 reject only non-default values.

*The right fix.* The setting was deleted, which is the normal treatment in this upgrade. Keeping one takes three conditions together. The code will still send API version `2023-06-01`, the call pins a model that accepts the parameter, and the code visibly relies on it, as with a documented determinism requirement or an A/B test on temperature. The tagging job met only the first.

*Follow-up.* The team noted that `extra_body={"temperature": ...}` can only ever help on `2023-06-01`, where the parameters still exist and each model decides whether to honour them. API version `2026-10-21` rejects all three on every model.